`max_uses` limits advisor calls within a turn, and the Claude API's advisor tool (beta) has no built-in cap for a whole conversation. Count the calls in your own code, as this Python loop over a Messages API response does, and remove the advisor from `tools` at your ceiling.

```python
for block in response.content:
    if block.type == "server_tool_use" and block.name == "advisor":
        advisor_calls += 1
```

Existing `advisor_tool_result` blocks can stay in the history. If thinking blocks are there too, the request can get a 400 error unless `thinking.block_binding.prefix_mismatch_behavior` is `"drop_block"` (beta, header `thinking-binding-controls-2026-08-01`).